An artifact's URL is what you hand Claude when you want it to read that artifact's comments in Claude Code. An artifact is a web page published from a session to claude.ai. Paste the link and say what you want done:

```text
Read the comments on https://claude.ai/code/artifact/5fbea6f3-... and make the changes the commenters ask for.
```

Comment reading needs Claude Code v2.1.221 or later. On versions before v2.1.326, feature-flag fetching must also be on, or Claude can't read or watch artifact comments.